Building on a colleague's Claude Science results starts with opening their shared chat on a computer. This is possible within one organization on a Team or Enterprise plan, as long as HIPAA compliance isn't enabled. For a question about one result, click the relevant part of an opened figure or table and send a comment; Claude receives it in a new chat of yours. To carry the whole analysis forward, select **Continue in your own chat** at the bottom.